# Operations runbook: recurring tasks for Claude Managed Agents sandboxes on Kubernetes

A running install of the `cma-sandboxes` Helm chart, which hosts Claude Managed Agents self-hosted sandboxes, has three maintenance jobs that an operator has to trigger.

| Trigger | Action |
|---|---|
| The TLS certificate nears day 825 | Recreate it and restart the dispatcher |
| The environment key changes | Restart the dispatcher |
| The cluster, network plugin, controller or settings change | Run `cma-dispatcher preflight` |

**Certificate renewal.** The dispatcher serves one self-signed certificate, which is also the CA that sandboxes trust. It is issued with `openssl req -x509 -newkey ec -pkeyopt ec_paramgen_curve:P-256 -nodes -days 825`, and its CN and `subjectAltName` must be the in-namespace Service address, such as `cma-dispatcher.cma.svc`. It is stored twice: in the TLS Secret `cma-dispatcher-tls`, and as `ca.crt` in the ConfigMap `cma-dispatcher-ca`. Before day 825, run the same creation commands again and restart the dispatcher. Sandboxes that are already running hold on to the old CA until they are replaced.

**Key changes.** The chart knows the environment Secret only by its name, `environment.secretName`. The key may therefore live in your own vault, with the External Secrets Operator or a similar tool writing a Secret of that name that holds `ANTHROPIC_ENVIRONMENT_KEY`, `ANTHROPIC_ENVIRONMENT_ID` and `ANTHROPIC_BASE_URL`. A new value in the Secret is not enough, because the dispatcher loads the key when it starts.

**Re-checking.** `cma-dispatcher preflight` verifies the install at the moment it runs, and nothing reruns its checks while the dispatcher is up. Repeat it whenever the cluster, its network plugin, the Agent Sandbox controller or the chart's settings change.